**Briefing: The Twelve Tools in the AUTONOMAD Plugin for Claude**

The Claude marketplace listing for AUTONOMAD, a travel plugin, names twelve tools. A tool here is a named function that the plugin makes available to Claude. The twelve divide into five search tools and seven others.

**Search tools.** Each of these begins with the prefix `search_` and names one category of travel planning: `search_hotels`, `search_flights`, `search_activities`, `search_events` and `search_dining`.

**The other seven.** Four have "booking" in their names, and three do not:

| Names containing "booking" | Remaining names |
|---|---|
| `create_booking_intent` | `get_capabilities` |
| `preview_booking_change` | `get_updates` |
| `request_booking_change` | `message_autonomad` |
| `cancel_booking` | |

**Reading the list alongside the product description.** The tool list should be read together with what AUTONOMAD says about the period after booking. According to the listing, once a traveler is booked, Claude can report what changed on the trip, such as a flight that has been moved. Rebooking and canceling come with a condition. A traveler who wants to ask Claude to rebook or cancel, including in the middle of a trip, has to add AUTONOMAD's Trip Concierge.

That condition matters because `cancel_booking`, `request_booking_change` and `preview_booking_change` appear in the same list as all the other tools. Their presence in the list does not remove the requirement that AUTONOMAD states for Trip Concierge.